Amazon Bedrock supports the browser and computer use SDK toolsets in beta through the Messages API. These Python and TypeScript classes connect Claude to a browser or desktop. The models listed for Bedrock are Claude Fable 5.1, Mythos 5.1, Fable 5, Mythos 5, Opus 5.5, Opus 5, Opus 4.8, Sonnet 5.5, Sonnet 5, and Haiku 5.5. Four models that have support on the Claude API are absent from the Bedrock list: Claude Fable 5.2, Mythos 5.2, Opus 5.6, and Sonnet 5.6.